# How to delete an external key config with the Claude API

The Claude API's beta organization endpoints include Delete External Key, which removes one external key config from an organization. The call is `DELETE /v1/organizations/external_keys/{external_key_id}`.

**Step 1: Make sure no workspace uses the config.** The Claude API rejects the request if any workspace still references the config, so a delete succeeds only once those references are gone.

**Step 2: Have the ID ready.** The only path parameter is `external_key_id`, a string that holds the ID of the External Key. Its maximum length is 2048. In the command below, the ID comes from the shell variable `EXTERNAL_KEY_ID`.

**Step 3: Send the request.** When you call the Claude API directly, the host is `api.anthropic.com` and your API key goes in as a bearer token:

```bash
curl https://api.anthropic.com/v1/organizations/external_keys/$EXTERNAL_KEY_ID \
    -X DELETE \
    -H 'anthropic-version: 2026-10-21' \
    -H "Authorization: Bearer $ANTHROPIC_API_KEY"
```

The `anthropic-version` header is an optional string on this endpoint. The command above sets it to `2026-10-21`.

**Step 4: Read the response.** A successful delete comes back with HTTP status 200 and a small JSON object:

```json
{
  "id": "ekey_01AbCdEfGhIjKlMnOpQrStUv",
  "external_key_id": "ekey_01AbCdEfGhIjKlMnOpQrStUv",
  "type": "external_key_deleted"
}
```

The `type` value `"external_key_deleted"` marks the object as a deletion result, and `external_key_id` tells you which External Key was removed. Compare it with the ID that you placed in the path if you want your script to confirm the match. The `id` field repeats the same value but is deprecated, so read `external_key_id`.